**When my agent goes over its token budget, should I just stop calling the API? I'd rather not abandon the work half finished.**

Ask for a wrap-up. With threshold compaction on the Claude Messages API (beta `compact-2026-01-12`) and `pause_after_compaction` enabled in the `compact_20260112` edit, each pause lets you count the compaction, save the response, and compare an estimate with your budget. In Python, where `TRIGGER_THRESHOLD` is the trigger value and `TOTAL_TOKEN_BUDGET` is your limit:

```python
if response.stop_reason == "compaction":
    n_compactions += 1
    messages.append({"role": "assistant", "content": response.content})

    if n_compactions * TRIGGER_THRESHOLD >= TOTAL_TOKEN_BUDGET:
        messages.append(
            {
                "role": "user",
                "content": "Please wrap up your current work and summarize the final state.",
            }
        )
```

This check misses pauses where safeguards block the summary, since the stop reason is then `refusal`. Look for the `compaction` block to catch those too.